**Why is `parent_agent_id` empty for my subagent?**

*Q: In Claude Code traces, my subagent's model calls have an `agent_id` but no `parent_agent_id`. I expected it to point back to the main session. Is data being dropped?*

Nothing is lost. On the `claude_code.llm_request` span in Claude Code's tracing beta, `agent_id` identifies the subagent or teammate that issued the request, and it is absent on the main session. `parent_agent_id` identifies the agent that spawned this one, but it is absent both for the main session and for agents spawned directly from it. So a request with neither attribute comes from the main session, one with only `agent_id` comes from an agent that the main session spawned, and one with both comes from an agent that another agent spawned.